**Should our whole platform team get `admin` just to manage environments?**

*They need to create environments on our self-hosted Claude Managed Agents server. I assumed admins couldn't touch other people's credentials anyway.*

That assumption is wrong. An administrator can start a session that uses any user's vault, so granting `admin` means trusting that group with every user's MCP tokens. Give the role only to groups you trust that far.

Map `admin` to exact group names in the `roles` list of your `auth.issuers` entry, which ties identity provider groups to server roles. Avoid patterns for this role:

```yaml
roles:
  - group: cma-admins
    role: admin
```